Deep into a long refactoring session, Ingrid installed a plugin in her Claude Code terminal. The summary mentioned a reload, a warning followed, and the new commands were nowhere to be found.

When an install summary says `Run /reload-plugins to apply.`, the panel closes and Claude Code normally runs that reload itself. The exception is a reload that would invalidate the prompt cache. In that case Claude Code warns and leaves the plugin pending, installed but not yet active in the session, which is what Ingrid saw.

If she needs the plugin now, she can activate it anyway:

```text
/reload-plugins --force
```

The price is one uncached request. Afterward she can type `/` and look for the plugin's skills, listed as `/<plugin>:<skill>`, to confirm that it loaded.